**Issue alerts and metric alerts in Sentry**

Issue alerts and metric alerts are Sentry's two types of alert rule. Issue alerts are rule-based and belong to one project; their body has `conditions[]`, `filters[]`, `actions[]`, `frequency` and `actionMatch`. Metric alerts put a threshold on an aggregate and are scoped to the organization; their body has `name`, `dataset`, `query`, `aggregate`, `timeWindow`, `thresholdType` and `triggers`, each trigger holding `label`, `alertThreshold` and `actions`. The sentry-api skill in Anthropic's claude-tag-plugins repository lists the paths:

```
GET/POST /api/0/projects/{org}/{project}/rules/
GET/POST /api/0/organizations/{org}/alert-rules/
```